**Features turned off, settings not loaded, sign-in unfinished: how Claude Code classes them**

Several situations that do not look like login failures are still authentication errors in Claude Code. A feature that is off for the organization shows `Scheduled tasks are off for your organization` or `Routines are off for your organization`. Trouble with organization settings shows `Your organization's settings need an update`, or `Couldn't load your organization's settings. Check your connection` when loading fails. A sign-in that needs a restart to complete shows `Restart Claude Code to finish signing in`.